A graduate student has a fresh laptop and a free afternoon. She wants to chat with her lab's agents from Claude Code and would like everything installed before she begins.

The TypeScript MCP server for Claude Managed Agents (`managed-agents/mcp-server-typescript` in anthropics/claude-quickstarts) has four requirements. It needs Bun, the `ant` CLI at version 2.0 or later, `@anthropic-ai/sdk` ≥ 1.0.0, and Anthropic authentication. The CLI installs with Homebrew:

```bash
brew install anthropics/tap/ant
```

She can authenticate in either of two ways. One is to run `ant auth login` once. The other is to get an API key from platform.claude.com and put it in `.env` as `ANTHROPIC_API_KEY`, after creating that file from the example:

```bash
cp .env.example .env
```

Either method is enough, so she picks `ant auth login` and skips the key.